**`raise ToolError(...)`**

`raise ToolError(...)` is the line that reports a tool failure in version 2 of the MCP (Model Context Protocol) Python SDK. It stops the tool's function and sends Claude the error message written inside the parentheses. The line works together with a check that detects the problem, such as an `if` statement. Each problem that a tool can run into needs both the check and the raise.

```python
from mcp.server.mcpserver.exceptions import ToolError

# Inside the book_room tool:
if response.status_code == 404:  # the check
    raise ToolError(
        f"No room has the ID {room_id}. "
        "Call find_available_rooms to look up the room's ID."
    )
```